A yoga studio owner asks her students for feedback on each online class held over Zoom. She has spotted a typo in one class's questionnaire and wants to drop the questionnaire from another class. Her nephew, who maintains her booking site, asks how many endpoints that takes.

It takes one path. In the Zoom Meetings API, as the Meetings reference in the Zoom plugin for Claude lists it, a meeting survey is managed at `/meetings/{meetingId}/survey`, and the HTTP method picks the action:

```
GET    /meetings/{meetingId}/survey  meetingSurveyGet
PATCH  /meetings/{meetingId}/survey  meetingSurveyUpdate
DELETE /meetings/{meetingId}/survey  meetingSurveyDelete
```

GET retrieves the survey, PATCH updates it and DELETE removes it, and the names on the right are operation IDs. He sends PATCH for the class with the typo and DELETE for the other, both under `https://api.zoom.us/v2`.